Daniel is writing his own client to connect a language model to his school district's library catalogue. He copied a short example message that asks the server what it can do, and a reviewer flagged it as incomplete because it says nothing about which client is calling or which protocol version it speaks.

The reviewer is right. In Model Context Protocol (MCP) version 2026-07-28, every request MUST include the required `_meta` request metadata fields, and that applies to `tools/list` (which discovers a server's tools) and `tools/call` (which invokes one). This metadata covers `io.modelcontextprotocol/protocolVersion`, `io.modelcontextprotocol/clientInfo` and `io.modelcontextprotocol/clientCapabilities`. The tool examples in the MCP specification leave `_meta` out purely to stay short, so a request pasted from them is unfinished. Daniel has to add the required fields to each request his client sends.